Priya maintains a small Python tool for a museum's education staff, who want short summaries of exhibition brochures stored as PDF files. She has the brochure's bytes loaded and is filling in the message for Claude on Amazon Bedrock, but she is not sure how to state what kind of file she is sending.

The file type is declared in the `"format"` field of the `"document"` object, the message block that carries a PDF to Claude on Amazon Bedrock. For a PDF, the value is `"pdf"`. It is one of three required fields, alongside `"name"` (the filename without extension) and `"source"` (the file bytes):

```python
with open("./brochure.pdf", "rb") as f:
    file_bytes = f.read()

content = [
    {"document": {"format": "pdf", "name": "brochure", "source": {"bytes": file_bytes}}},
    {"text": "Summarize this brochure for a school group"},
]
```